# Design note: limits of credential protection in the Claude Code sandbox

**Baseline.** Claude Code hides common credential locations from sandboxed commands by default, and the `preset` key of `sandbox.credentials` governs that list. Anything else is protected only once it is declared. The `sandbox.credentials` object also takes `files`, `envVars`, `allowPlaintextInject`, `awsPairs` and `sigv4`, and each entry pairs a file `path` or a variable `name` with a `mode`.

**Choosing a mode.** Pick `deny` when sandboxed commands should go without the secret: a file's contents are hidden, and a variable is missing from the environment the command starts with. Pick `mask` when outbound requests still need the secret: the command holds a placeholder, and the sandbox proxy substitutes the real value as the request leaves.

**Limit 1: excluded settings sources.** The `--setting-sources` flag can exclude a source, and the effect on its entries depends on which one is left out.

| Excluded source | Result |
| :- | :- |
| Project or local settings | No entry from that source applies |
| User settings | `deny` entries hold, file masks turn into read blocks, variable masks are dropped |

A dropped variable mask means that commands see the real value.

**Limit 2: nested user namespaces.** On Linux and WSL2, `sandbox.allowNestedUserNamespaces` (v2.1.305 or later) lets sandboxed commands create user namespaces. While it is `true`, neither `credentials.files` entries nor protected paths nor any other sandbox restriction should be relied on against a malicious command, and auto-allow mode can run that command without asking permission. An organization with a security team should be consulted through that team before the key is turned on.